The `--model` flag, the `ANTHROPIC_MODEL` environment variable, and the `model` setting in Claude Code share one behavior: a mistyped value isn't rejected up front. The session starts, and the first request produces "There's an issue with the selected model". On the Anthropic API, you can see a warning that suggests the closest name if the value nearly spells a model name or alias and doesn't start with `claude-`.